**Where do the ideas behind the bio-research plugin's Intuition Pumps skill come from? Is there a paper I can cite?**

There is. The Intuition Pumps for Scientific Problem Ideation skill states that it is based on the problem choice framework developed by Michael A. Fischbach and Christopher T. Walsh. That framework is described in "Problem choice and decision trees in science and engineering," published in Cell in 2024. The skill itself is a reference file within the scientific-problem-selection skill of Anthropic's bio-research plugin, and it directs Claude in helping scientists generate and critically evaluate research ideas.